BlockchainQuery supports Solana as one of its six protocols, and the plugin's Claude marketplace listing shows five tools for it:

```
solana_get_balance
solana_get_account
solana_get_block
solana_get_transaction
solana_get_signatures
```

All five names share the `solana_get_` prefix. Like the rest of the plugin, which gives Claude real-time blockchain data through Pocket Network's decentralized RPC (remote procedure call) gateway, they need no API key.